The comparable company analysis skill, one of Anthropic's pre-built financial skills for Claude, automates a valuation workflow using live market data from Model Context Protocol (MCP) connections to S&P Capital IQ, Daloopa and Morningstar. Anthropic's December 19, 2025 example lists four steps. First, the skill identifies which data sources to query (discovery). Second, the MCP connections pull live financial data. Third, the skill applies the methodology and formats the output (orchestration). Fourth, the skill validates against compliance requirements (performance).